**`onCommandChannelConnectResult` in the Zoom Video SDK**

`onCommandChannelConnectResult(bool isSuccess)` is the Zoom Video SDK delegate callback that reports whether the command channel has connected. The Windows command channel example in the partner-built Zoom plugin says an app should wait for it to fire with `true` before sending commands, because an unconnected channel is the cause it gives for commands not being received.

```cpp
void onCommandChannelConnectResult(bool isSuccess) override {
    if (isSuccess) {
        // Now safe to send commands
    }
}
```